**My team reaches Claude through Google Cloud, the Anthropic managed option. How do I get a skill version there, and where do my project and workspace go?**

Both go in the URL. On Google Cloud (Anthropic managed), the Get Skill Version request is sent to `claude.googleapis.com`, and an access token printed by gcloud serves as the bearer token:

```bash
curl https://claude.googleapis.com/v1/projects/$ANTHROPIC_GOOGLE_CLOUD_PROJECT/locations/global/workspaces/$ANTHROPIC_GOOGLE_CLOUD_WORKSPACE_ID/invoke/v1/skills/$SKILL_ID/versions/$VERSION \
    -H 'anthropic-version: 2026-10-21' \
    -H "Authorization: Bearer $(gcloud auth application-default print-access-token)"
```

The project follows `/projects/`, the location segment is `global`, and the workspace ID follows `/workspaces/`. After `/invoke` comes the endpoint's usual path, `/v1/skills/$SKILL_ID/versions/$VERSION`, where you supply the skill's identifier and the version you want.